Farmers using an irrigation scheduler ask whether to water tomorrow. The app, built on the Claude API with `claude-opus-5-6`, fetches conditions through its own function. When the upstream service is down, the code currently sends back a blank answer that looks like success.

The function is a client tool: Claude requests it with a `tool_use` block and the app runs it. For an execution error such as a network failure, put the error message in `content` and add `"is_error": true`, inside a user message:

```json
{
  "role": "user",
  "content": [
    {
      "type": "tool_result",
      "tool_use_id": "toolu_01A09q90qw90lq917835lq9",
      "content": "ConnectionError: the weather service API is not available (HTTP 500)",
      "is_error": true
    }
  ]
}
```

The `tool_use_id` is the `id` of the failed call. Claude can then try the tool again or tell the farmer what happened, so cap the retries in the loop.